**Q: Do the dashboard, the agent and CI in Anthropic's Verifiable React sample each have their own verification logic and result labels?**

They share both. Verifiable React, in the anthropics/cwc-workshops repository, uses a single verdict taxonomy: `PASS | FAIL | BLOCKED | SKIP`. Individual checks are marked `ok`, `fail`, `warn` or `probe`.

One code path, `runFixture()`, serves all three consumers, following the runner's sequence of mount → act → verify → verdict. The dashboard calls it through its "Run all" button, which produces a verdict grid. An agent reaches it through `window.__verify.runAll()`. CI reaches it through `bun run verify`, which runs the vitest matrix.